`.DS_Store`, `Thumbs.db`, `desktop.ini`, and `__MACOSX` entries block a Claude plugin directory submission when they are in the plugin folder, the folder that contains `.claude-plugin/plugin.json`. They have to be removed. The developer portal words the problem differently at its two checkpoints. During validation, the message begins "This is a macOS or Windows system file". After submission, the finding carries the title **Files in the repository the scanner won’t accept**.